A contractor has just inherited a customer-support bot that runs on the Claude API. The previous developer left no notes about the account. Before planning a launch to more users, she wants to know what level the client's organization has reached, and she has been trying to guess it by sending bursts of test requests until something fails.

Guessing is unnecessary, because the level is displayed at Settings > Limits. That page shows the organization's current usage tier, one of the levels from Tier 1 to Tier 4. The tier matters for her launch plan since it determines both the organization's rate limit and its monthly spend limit. It also increases automatically as the organization reaches certain thresholds while using the API, so she should check Settings > Limits again closer to launch.